**Diagnosing a 200K window or 967K compaction in gateway terminal sessions**

Unexpected context behavior in a Claude Code terminal session on a Claude apps gateway can point to an old client. Sizing an Opus or Fable model at 200K tokens when its ID lacked the `[1m]` suffix was how versions before v2.1.287 worked. Compacting a 1M-window session only at roughly 967K tokens was the behavior of versions before v2.1.334. In both cases, have the developer update Claude Code.